Last month a software vendor learned only at month's end that a few engineers had sharply increased their Claude Enterprise spending. The platform team wants to hear about such jumps within a week.

A week-over-week check combines two APIs. First, pull 2 weeks of daily rows from the cost endpoint of the Usage and Cost Analytics API, with `time_bucket_width="1d"` and `group_by=["actor"]`, going through every page. Next, group the rows by `group.actor.user_id` and sum each member's most recent 7 days and prior 7 days. Flag anyone whose recent week exceeds the prior week by a chosen multiple, for example three.

For flagged members, adjust the cap with `POST /v1/organizations/spend_limits` in the Spend Limits API, or contact them. An Enterprise Admin API key needs `read:analytics` for the report and `write:spend_limits` for the change. The Spend Limits API serves Claude Enterprise organizations only.